**Q: I pay for Claude Max. Can I just delete my account today and be done with it?**

Not straight away. A paid Claude account on a Pro or Max plan follows a set order:

1. Cancel your subscription from your Billing settings.
2. Wait until your current subscription period ends.
3. Delete the account once the subscription has lapsed.

So cancelling is the step for today, and the deletion comes later. When the subscription has lapsed, you can delete the account on the web at claude.ai or in Claude for iOS or Claude for Android. Deletion is permanent and removes your access to conversations and projects, so the waiting period is a good time to export your data on web or desktop.